The legal-builder-hub cold-start-interview skill (anthropics/claude-for-legal) tells Claude to make an extra offer to users who didn't upload a registry list, meaning a list of community-skill registries they watch. After the five profile questions, Claude offers to write the watched registries and update preferences up as a standalone policy note. The note holds the same content saved to the profile, formatted so that teammates or a new builder can see which sources are trusted and how updates should be handled.